**Simplest sensible caching setup for a Claude tutoring bot?**

*Python SDK, long back-and-forth sessions.*

Begin with automatic caching, a single top-level `cache_control` that manages breakpoints itself as the conversation grows:

```python
client = anthropic.Anthropic()

response = client.messages.create(
    model="claude-opus-5-6",
    max_tokens=1024,
    cache_control={"type": "ephemeral"},
    system="You are a patient algebra tutor.",
    messages=[{"role": "user", "content": "Explain factoring."}],
)
```

A real prompt must reach the minimum token count for your model and platform before it is cached. Switch to explicit breakpoints, `cache_control` on individual content blocks, when sections of the prompt change at different rates. Either way, put stable, reusable material at the beginning of the prompt: system instructions, background information, large contexts and frequently used tool definitions. Review cache hit rates regularly and adjust.